A developer at a game studio is defining a data structure to hold whatever comes back after her tool modifies a Claude API key. She wants to know which fields to expect so that her admin screen can refresh a row straight from the reply.

A successful call to the Claude API's Update API Key endpoint, `POST /v1/organizations/api_keys/{api_key_id}`, returns HTTP status 200 with an `APIKey` object. Anthropic's example response contains eleven fields: `id`, `created_at`, `created_by`, `expires_at`, `key_type`, `name`, `partial_key_hint`, `principal`, `scope`, `status` and `type`. In that example, `type` has the value `"api_key"`, `name` is `"Developer Key"` and `status` is `"active"`, while `created_by`, `principal` and `scope` are nested objects. Because `name` and `status` appear in the response, her screen can display those values directly after an update.